A door, quest, switch or event in an RPG Maker MV or MZ game that behaves differently from what its maker expects is one of the cases a particular Claude skill is written for. Other cases include questions about how part of the project works, requests to find bugs, and work on such a game in general. The skill is rpg-maker-project, and it comes with oasis-b's plugin Living World Kit Lite for RPG Maker.